**Can I trust `output_tokens` on assistant messages once I deduplicate?**

*I've been deduplicating Claude Agent SDK assistant messages by ID, so I assumed all my per-step numbers were now right, output tokens included. They are, aren't they?*

Only partly. Deduplicated per-step usage is accurate for input tokens and cache tokens, but `output_tokens` on an assistant message is a placeholder. Claude Code builds the assistant message from the usage the API reported at `message_start`, before the response was generated, so the real output count isn't known yet. Every assistant message from that same API response carries the same placeholder.

The real count arrives at the end of the response, and Claude Code adds it to the result message. In both the TypeScript and Python SDKs, read output tokens from there, and keep using assistant messages for input and cache tokens.